**`skills/list` and `skills/get`**

`skills/list` and `skills/get` are the two skill methods of the MCP Inspector CLI client. The first needs no companion flags, and the second requires `--uri`. Both accept the `--verify` option, which checks the skills that the Model Context Protocol server returns. The `<uri>` below stands for the skill's URI.

```bash
mcp-inspector --cli node build/index.js --method skills/list
mcp-inspector --cli node build/index.js --method skills/get --uri <uri>
```